A university's curriculum office normally asks its agent to compare four or five course syllabi, which a few delegated copies handle well. At the end of term the request becomes "map overlapping topics across all 600," and a handful of helpers is a poor match.

In Claude Managed Agents (beta), a dynamic workflow run handles work with many pieces, such as hundreds of documents, better than a roster (the list of subagents a coordinator can call). Any agent whose work splits into independent pieces should have workflows as well as a roster, along with a `system` prompt line saying when to start a run. These arguments go to the Python SDK's `client.beta.agents.create(...)`:

```python
system="Delegate independent syllabus comparisons to copies of yourself. When a request covers hundreds of syllabi, start a workflow run that reads them in parallel and combines the findings.",
multiagent={"type": "multiagent_20261001",
            "subagents": {"type": "enabled", "predefined_agents": [{"type": "self"}]},
            "workflows": {"type": "enabled"}},
```